**Q: I'm new to this. What goes into the prompt in NRI's document review setup, and what comes back?**

In Nomura Research Institute's (NRI) document review system, which runs on Claude in Amazon Bedrock, the prompt combines two things. The first is the document under review, a complex Japanese document containing specialized terminology, with financial documents given as an example. The second is a checklist. Working from the document and the checklist together, the system identifies issues and suggests corrections. According to Anthropic's case study on NRI, the prompts also draw on past review examples stored in a database, which are included as few-shot examples, meaning sample reviews placed in the prompt.